**Tracking headers per conversation, not per request**

A client that builds its beta headers fresh for each request can drop one it still needs. On the Claude Messages API, once a system message has defined a server tool by value (a beta feature under `inline-tools-2026-09-15`) and that tool requires a beta header of its own, all subsequent requests in the conversation have to send it. Storing the required headers alongside the message history is one way to keep them. The underlying rule is that dated tool types keep their own beta headers.